**`Programs.Efs.Status` (C#, Go) and `programs.efs.status`**

`Programs.Efs.Status` is how Anthropic's C# and Go SDKs spell the user profile field otherwise written `programs.efs.status`. Under either spelling, the value `active` means that Anthropic has approved the end customer's profile for Enterprise Frontier Safeguards (EFS). A platform on Amazon Bedrock reads the field from a retrieved profile before going on with onboarding. In the Anthropic Python SDK:

```python
client = anthropic.Anthropic()

profile = client.user_profiles.retrieve(profile_id)

print(profile.programs)
```